**`TUNNEL_DOMAIN` and how to load it**

`TUNNEL_DOMAIN` is the shell variable that keeps an MCP tunnel's domain available for later steps of the Docker Compose install on Claude Platform, where MCP tunnels are in research preview. The domain looks like `abcd1234.tunnel.anthropic.com`. When the setup component of the programmatic flow has run, load the value from `data/` and print it to check it:

```bash
export TUNNEL_DOMAIN=$(sudo cat data/tunnel-domain)
echo "$TUNNEL_DOMAIN"
```

In the manual flow, copy the value from the **Domain** field on the tunnel detail page in the Claude Console.